**Which model handles which stage of a chunked summary**

A chunked summarization pipeline has two kinds of calls: many interim ones, one for each chunk of text, and a single last one that merges the partial summaries. These stages do not have to share a model. In the meta-summarization example of the Claude Cookbook's "Summarization with Claude" guide, published August 7, 2024, the per-chunk calls go to Haiku under the model ID `claude-haiku-5-5`, while the merging call goes to Sonnet under the model ID `claude-sonnet-5-5`.